During code review, a platform engineer looks at a colleague's overnight reporting agent and asks an awkward question: what if a reply says it wants a lookup but lists nothing to run? The loop condition would stay true, no new request would be sent, and the job would never finish.

The Claude Cookbook's tool-use loop for extended thinking, built on the Claude API with Claude Sonnet 5.5 and the Anthropic Python SDK, guards against this case. The loop runs while the stop reason is `tool_use`. Inside it, the code collects the `tool_use` blocks, which are Claude's individual tool requests. When the stop reason is `tool_use` but that list is empty, the code prints a message and breaks out:

```python
while response.stop_reason == "tool_use":
    tool_use_blocks = [block for block in response.content if block.type == "tool_use"]
    if tool_use_blocks:
        ...  # run the tools, append results, send the follow-up request
    else:
        print("No tool_use block found in response.")
        break
```